`fs.readFileSync("./sample.png")` and `path.dirname(fileURLToPath(import.meta.url))` answer two different needs in an ES module (ESM) TypeScript script that uses the Claude API. The first takes a bare relative path, which resolves against the current working directory. The second gives the directory of the script itself, for paths that are relative to the script. Neither relies on `__dirname`, which is undefined in ES modules.

```typescript
fs.readFileSync("./sample.png"); // cwd-relative
const here = path.dirname(fileURLToPath(import.meta.url)); // script's directory
```